`defer_loading: true` on a tool declared in `tools` keeps that tool withheld from Claude until a `tool_addition` block surfaces it. This applies to mid-conversation tool changes, a beta feature of the Claude Messages API on models such as `claude-opus-5-6`. Without the setting, every tool in `tools` is offered from the start of the conversation. A `tool_addition` block has a second use as well: it re-offers a tool that an earlier `tool_removal` block withdrew.